About 0.8× on one draw and about 1.5× on another: those were the per-run costs of a top-tier Claude model at low effort, relative to the mid tier at medium effort, in one measured eval program. The top tier solved more cases each time, and the mid-tier baseline was itself only one draw. Landing on both sides of that baseline shows overlapping cost bands between adjacent tiers, which is why ranking configurations by tier cannot be trusted to rank them by cost.